**Q: I'm writing my first rule for the hookify plugin by hand. I assume I have to fill in `action` every time, along with everything else?**

No, `action` is optional. In a hookify rule file, the required frontmatter fields are `name`, `enabled` and `event`. The plugin's writing-hookify-rules skill gives this basic structure, which has no `action` line at all:

```markdown
---
name: rule-identifier
enabled: true
event: bash|file|stop|prompt|all
pattern: regex-pattern-here
---

Message to show Claude when this rule triggers.
Can include markdown formatting, warnings, suggestions, etc.
```

The `event` line lists the available choices, and a real rule picks one of them. The `pattern` line holds the regex to match, and the markdown below the closing `---` is the message body.